Infobip Message, according to its Claude Marketplace listing, lets an AI agent send messages across SMS, RCS, MMS, and Viber through a single tool call. The listing adds that delivery reports can come back to the agent, "so your agent knows whether the message landed." It presents these reports as a possibility, while sending across the four channels is the core function it describes.